**A runner that couldn't use its CA or client certificate files**

One reason that a Claude Code runner gives for failing to reach the self-hosted Agent Proxy is that this runner couldn't use its CA (certificate authority) or client certificate files. Two checks on those files address it. First, confirm that each file is valid PEM. Second, confirm that the client key matches the client certificate.